**Should users see the reasoning, or only the progress?**

That question decides how to configure summaries for Claude Opus 5.6 on the Messages API. Progress here means progress updates, the longer passages that the model writes between tool calls. If progress alone should appear and reasoning should remain hidden, send the `thinking-display-updates-2026-08-18` beta header and choose the beta value `"updates"`. If reasoning may appear too, choose `"summarized"`, and expect both kinds of summary to arrive intermixed. Either value goes in the `display` field of the request's `thinking` object.

```json
{ "type": "adaptive", "display": "updates" }
```